Stock questions at a garden centre ("Do you have dwarf apple trees in the Leeds branch?") should be answered by Claude calling the shop's own PHP inventory functions. The developer wants a library to handle the back-and-forth, and hasn't yet chosen between the Claude API and Microsoft Foundry.

That choice determines how much code gets written. The Agent SDK is not available for PHP. What Anthropic's PHP SDK offers for tool use is a beta tool runner, called as `$client->beta->messages->toolRunner()`.

The runner lives under `->beta`, and through at least SDK version 1.22.0 two clients lack that property: `Foundry\Client` for Microsoft Foundry and `MantleClient` for Amazon Bedrock. On either of them the shop uses the manual tool loop, meaning that its own code drives the exchange of tool calls and results. With `Anthropic\Client` on the Claude API, the beta runner is available.